A logistics chatbot provider has two customers ready for zero data retention (ZDR). One matched Anthropic's eligibility list. The other qualifies under criteria that Anthropic approved in writing. The developer needs to tell Claude Platform about both.

Each is marked by updating its user profile with `POST /v1/user_profiles/{id}`, under the `platform-efs-attestation-2026-11-05` beta. The value of `efs_edc_20261119` in `policy_attestations` states the basis. For the list match, it names the list version used:

```json
{
  "policy_attestations": {
    "efs_edc_20261119": {
      "type": "list",
      "eligibility_list_id": "elst_011CZkZEw1jJdr7oATSiWoB2"
    }
  }
}
```

For the customer who meets written criteria, no list ID is given:

```json
{
  "policy_attestations": {
    "efs_edc_20261119": {"type": "policy"}
  }
}
```

The sample `elst_` ID should be replaced with the real version's ID. The update leaves other keys in `policy_attestations` unchanged, so the developer doesn't have to resend them.